A DevOps engineer is asked for a credential that lets Claude read the company's plugin projects on GitLab, and she wants to grant no more than the job needs.

A GitLab-synced plugin marketplace (beta, on Claude Team and Enterprise plans) distributes plugins from a repository and reads it with a GitLab access token. Personal, group, and project access tokens all work. The token's user needs at least the Reporter role on the marketplace project and on any plugin source projects on the same host.

The required permissions depend on the kind of token:

- A legacy (scoped) token needs at least the `read_api` scope.
- A fine-grained personal access token needs the Project: Read, Branch: Read, and Repository: Read permissions.

These cover reading. Having Claude create the webhook for automatic sync takes optional extra rights; without them she adds the webhook by hand once.